The newest hire at a hiking-route recommender needs to get into the Claude Console web interface, and the team lead is unsure which permission opens it.

On Claude Platform on AWS, the IAM action is `AssumeConsole`, and a principal can receive it in three ways. `AnthropicFullAccess` includes it through `aws-external-anthropic:*`. `AnthropicLimitedAccess` allows it only under a condition, for which the policy's entry in the AWS Managed Policy Reference is the place to look. A custom policy can also grant `aws-external-anthropic:AssumeConsole`.

`AnthropicReadOnlyAccess`, `AnthropicInferenceAccess` and `AnthropicSelfHostedEnvironmentAccess` do not list the action. It also does not bind to a workspace ARN, so a wildcard statement scoped to one workspace leaves it out. Before granting it, the lead should check what kind of role the hire uses, because a role limited to one workspace should not be given `AssumeConsole`.